Tokens from other customers of the same hosted CI service would be accepted by a Workload Identity Federation rule that never says whose workloads it trusts. The Claude API refuses such a rule for some issuers, GitHub Actions and GitLab.com among them, and that protection can't be counted on elsewhere. When writing an `anthropic_federation_rule` in Terraform, name your organization, project, or repository in each rule whose issuer serves many customers, which is what a shared issuer means.